An engineer at a property-management company has turned his Opus agent down to its lowest effort level and assumes he has hit the cost floor for full accuracy.

Comparing across model tiers on the Claude API can show otherwise. The Claude Cookbook notebook "Cost Optimization on the Claude API" (August 9, 2026) ran an insurance-claims agent against ten test claims with prompt caching (reusing tokens on later turns) enabled. In the saved run, Opus at low effort scored 10/10 at about $1,205 per 10,000 tasks. Sonnet at high effort also scored 10/10 in both trials, at $526 and $548 per 10,000 tasks, less than half that cost.

He should add Sonnet with `output_config={"effort": "high"}` to his own test runs. Model choice directly constrains the product's intelligence, and agent loops are nondeterministic, so the switch is justified only if his own cases keep passing over repeated trials.